# Worked example: from a session list down to one thread's events

A developer is building a Go tool that browses Bedrock sessions and their threads through the Anthropic Go SDK's beta `client.Beta.Bedrock` namespace. The `sessionID` and `threadID` strings come from the user's selection, and the params values are already filled in.

The first screen lists sessions with GET /v1/sessions. This result is a `*pagination.BidirectionalPageCursor[anthropic.BetaManagedAgentsBedrockSessionListItem]`, whereas the thread and thread event lists below use `*pagination.PageCursor`.

```go
sessions, err := client.Beta.Bedrock.Sessions.List(ctx, sessionListParams)
```

Picking a session shows its threads. `Threads.List` takes the `sessionID`, calls GET /v1/sessions/{session_id}/threads, and returns a `*pagination.PageCursor` of `anthropic.BetaManagedAgentsBedrockSessionThread`.

```go
threads, err := client.Beta.Bedrock.Sessions.Threads.List(ctx, sessionID, threadListParams)
thread, err := client.Beta.Bedrock.Sessions.Threads.Get(ctx, threadID, threadGetParams)
```

`Threads.Get` calls GET /v1/sessions/{session_id}/threads/{thread_id}. Although that path has two IDs, the only positional ID is `threadID`; `Threads.Archive` works the same way. The tool has no create, edit or delete buttons for threads, because `New`, `Update` and `Delete` do not exist there.

The last screen shows the thread's events in two ways.

```go
events, err := client.Beta.Bedrock.Sessions.Threads.Events.List(ctx, threadID, eventListParams)
stream := client.Beta.Bedrock.Sessions.Threads.Events.StreamEvents(ctx, threadID, eventStreamParams)
```

`List` takes `anthropic.BetaBedrockSessionThreadEventListParams`, calls GET /v1/sessions/{session_id}/threads/{thread_id}/events, and returns `*pagination.PageCursor[anthropic.BetaManagedAgentsBedrockSessionEventUnion]`. `StreamEvents` takes `anthropic.BetaBedrockSessionThreadEventStreamParams` and calls GET /v1/sessions/{session_id}/threads/{thread_id}/stream, a path without an `events` segment. Its single return value is `*ssestream.Stream[anthropic.BetaManagedAgentsStreamBedrockSessionThreadEventsUnion]`, with no `error`. This screen only reads, since thread events have no `Send` method.